**Q: New to this. My repo already has a CLAUDE.md and some skills. How do I get my Claude Agent SDK script to use them?**

Include `"project"` in the setting sources option. That loads CLAUDE.md, skills and hooks from the current directory. The option is spelled differently in each language of the Claude Agent SDK.

Python:

```python
options = ClaudeAgentOptions(setting_sources=["project"])
```

TypeScript, in the `options` object for `query()`:

```typescript
settingSources: ["project"]
```

CLAUDE.md is the right home for persistent rules, because its content is re-injected on every request. Instructions given only in the initial prompt may not be preserved after compaction, the step in which the SDK replaces older messages with a summary.